**My connector has nothing to do with payments or image generation. Can I skip those policy acknowledgments in the submission?**

No. The Compliance step of the Claude Connectors Directory developer portal has seven policy acknowledgments, and all seven are required. They cover:

1. The directory guidelines
2. First-party API usage
3. Financial transactions
4. AI media generation
5. Prompt injection
6. Conversation data collection
7. Public documentation

So you acknowledge the financial transactions and AI media generation items along with the rest, even though your MCP server does neither. Compliance is step nine of ten, just before Review and submit.